**What your organization owns under Enterprise Frontier Safeguards: a handover checklist**

An engineer who inherits an Enterprise Frontier Safeguards (EFS) setup on Claude Platform should be able to name an owner for each item below. EFS is in beta and provides Zero Data Retention to eligible organizations that use Claude's most capable models, such as Claude Fable 5.2.

- [ ] **The terms.** An Organization Admin accepted the EFS and Enterprise Data Controls terms. That acceptance gave the organization Enterprise Data Controls as well as EFS, so both are available to you.
- [ ] **The bucket.** EFS requires customer-owned storage, which keeps Sealed Safety Data in your own cloud account. Sealed Safety Data means prompts, responses, and model reasoning, encrypted in Anthropic's format. Your team can't read it, even in your bucket. Anthropic doesn't charge for EFS, but your cloud provider bills for storage, reads, writes, and data egress as usual.
- [ ] **The key.** Find out whether the setup uses a customer-managed key, which encrypts your data with a key held in your organization's own key management service. Your own key is recommended for EFS, and an Anthropic-managed key is the other choice. Customer-managed keys also work with Anthropic-managed storage.
- [ ] **The Safety Case reviewers.** Safety Cases are flagged cases that automated safety monitoring finds. Anthropic sends them to your organization, and your people are responsible for receiving, investigating, and responding to each one. Anthropic Human Review is always off with EFS.
- [ ] **The PHI rule.** Everyone who sends traffic to an EFS workspace knows not to include protected health information (PHI). EFS is not a HIPAA-eligible service, and a Business Associate Agreement doesn't cover it.